**Handover note: the S3 bucket's expiry is 3,650 days, and Terraform won't remember it for you**

You are taking over a Terraform-built Amazon S3 bucket that serves as customer-owned storage for Enterprise Frontier Safeguards (EFS, in beta). Customer-owned storage means that the bucket sits in our AWS account rather than Anthropic's.

*Where the file came from.* The **Create in AWS** step in the Claude Console hands out either a CloudFormation template or a Terraform file, and we took Terraform. Read any such file before you run it. It spells out the complete policy of each role, including all actions and conditions.

*What we changed.* We set `review_expiry_days`, the only value we can set ourselves. CloudFormation calls it `ReviewExpiryDays`. It is the number of days after which Safety Case files and our team's responses expire. Values go up to 9,999, the default is 2,555 (about 7 years), and ours is 3,650. Summaries expire after 28 days, because that is sooner than our number.

*What to do on each apply.* Pass `review_expiry_days` every time. An apply that omits it returns the setting to the default of 2,555.

*Why the omission matters here.* Going from 3,650 to 2,555 lowers the number, and any new number reaches the files that the bucket already holds. A lower number can expire older files and remove earlier versions, which are the copies that remain after a file expires, is replaced or is deleted. A forgotten value can therefore have the same effect as a deliberate cut.